**`cannot_sign_out_membership_admin`**

`cannot_sign_out_membership_admin` is an error code returned with HTTP status `403` by Sign Out User, the Claude API endpoint `POST /v1/organizations/users/{user_id}/sign_out` that is in beta for Claude Enterprise organizations. It appears when two conditions hold together: the member being signed out is a membership admin, and the person who owns the calling API key or token is not allowed to sign out membership admins.